Finding governed data, checking sensitivity before querying, looking up glossary terms and getting safe-usage guidance are four tasks a person can bring to Claude when the enterprise catalog is in Informatica Intelligent Data Management Cloud. These four are the uses named, in that order, on the Claude marketplace listing for the plugin called Informatica, which illustrates every one of them with a sample request.